**Claude Mythos Preview with `inference_geo`: which platforms?**

Only the first-party Claude API lists it. There, Claude Mythos Preview supports data residency, the `inference_geo` control over where inference runs, in both the Messages API and Claude Managed Agents.

It does not appear on the data residency model lists for Claude Platform on AWS or Claude Models on Google Cloud (Anthropic managed). Those two differ on the rest of the Mythos family. The Anthropic-managed Google Cloud platform lists Claude Mythos 5.2, 5.1 and 5 through the Messages API, whereas Claude Platform on AWS lists no Mythos models for data residency.